**Team FAQ: rolling out `eager_input_streaming` across Claude SDK services**

*What does the option do?* On a streamed Claude API request, it lets a user-defined tool's input arrive as it is generated, where the default buffers and validates each parameter first. Non-streaming requests ignore it, and it is not a valid field on server tools.

*Our TypeScript service is pinned below `@anthropic-ai/sdk` 0.136.0. Are we blocked?* No. That release is where the tool-runner (beta) helpers `betaZodTool()` and `betaTool()` start accepting the option directly. Before it, write:

```ts
const tool = { ...betaZodTool({...}), eager_input_streaming: true }
```

*Where is it in Go, Java, Ruby, C# and PHP?* On the tool param type, under each language's naming style: `EagerInputStreaming`, `.eagerInputStreaming(true)`, `'eagerInputStreaming' => true` or `eager_input_streaming:`. Ruby `BaseTool` subclasses use `tool_options eager_input_streaming: true`.

*Do our typed tool definitions reject incomplete input?* Several do not. A required field can be absent and still pass through Java's annotated classes, Go's struct tags and Ruby's `BaseTool`. TypeScript `betaTool()` and PHP's `BetaRunnableTool` give `run` the parsed value as is. Owners of such tools validate inside `run` or keep the option off for that tool.

*Will enabling it cause malformed parameters?* It changes who deals with them. A parameter that arrives broken in eager mode would have come from the buffering server as a single string value, equally broken.

*Can a platform reject the field?* Older Amazon Bedrock deployments (Opus 4.5 / 4.6, Sonnet 4.0 / 4.5, Haiku 4.5) have returned 400 on it; drop it there if they do. A proxy or gateway may refuse it too.